To get registered with a server, an MCP client had two routes at the time of SEP-991, the Model Context Protocol (MCP) proposal created 2025-07-07. One route was manual: a developer or user registered the client with every server, which is called pre-registration. The other happened just in time, by submitting client metadata to the authorization server's register endpoint, which is called Dynamic Client Registration, or DCR.